**Q: I've always told Claude to answer confidently and never hedge, because I thought that made answers more reliable. A reviewer flagged it as a hallucination risk. Who's right?**

Your reviewer has a point. Allowing Claude to express uncertainty is one of the techniques Anthropic lists for minimizing hallucinations, meaning made-up or unsupported content, in Claude's outputs. An instruction never to hedge takes that option away. Replace it with wording that gives Claude permission to be unsure, for example:

```
If you aren't sure of the answer, say so.
```

Two other techniques serve the same goal in a Claude API application: grounding responses in direct quotes and verifying claims with citations.